Two generated samples sit in Dmitri's notebook, and he wants dozens before shipping his recipe-analysis prompt. He has been rerunning cells by hand. The Claude Cookbook recipe "Generate synthetic test data for your prompt template" (August 2024), a Python notebook using the Claude API with `claude-sonnet-5-5`, suggests producing more test cases by running the generation code in a loop. It also suggests editing the planning further. The planning is the `<planning>` block in which Claude reasons about realistic values for each template variable, and the notebook keeps it in `planning_text`. Each generated case is a dictionary of variable names and values that the notebook appends to a list:

```python
USER_EXAMPLES.append(extracted_variables)
```

Dmitri wraps the generation step in a loop and revises `planning_text` when he wants different kinds of cases.